An alert that pages someone when an hourly agent check hasn't started by 10:03 will sometimes go off with nothing wrong. In the Claude Managed Agents beta, a cron-triggered deployment on an hourly schedule can fire up to 9 minutes after its nominal time, because execution is jittered to spread load. The mistake behind the alert is treating the timestamps in `upcoming_runs_at` as a basis for a deadline, when they only show the configured schedule.